**Q: I'm an admin on our GitLab side. Is that enough to set up GitLab for Claude Tag myself, or do I need to pull someone else in?**

GitLab rights cover only half of it, since the setup needs permissions in two systems. In your Claude organization, adding a connector requires either the **Owner** role or the **Claude Tag Admin** permission. In GitLab, you need permission to create a user (or a service account, on tiers that offer one) and to add that user to the groups or projects Claude should reach. If you lack both Owner and Claude Tag Admin in the Claude organization, someone who holds one of them has to add the connector.